**Decision guide: polls, registrants and results in the Zoom Meetings API**

The questions below lead to the right Zoom Meetings API operation, using the endpoint inventory in the Zoom plugin for Claude (anthropics/knowledge-work-plugins). Paths are appended to `https://api.zoom.us/v2`.

**Are you creating one item or many?**
- One poll: `POST /meetings/{meetingId}/polls` (`meetingPollCreate`).
- Many polls: `POST /meetings/{meetingId}/batch_polls` (`createBatchPolls`).
- One registrant: `POST /meetings/{meetingId}/registrants` (`meetingRegistrantCreate`).
- Many registrants: `POST /meetings/{meetingId}/batch_registrants` (`addBatchRegistrants`).

Both bulk paths put `batch_` in front of the resource name, directly under the meeting.

**Do you need the whole list or a single record?** For lists, send `GET` to `/meetings/{meetingId}/polls` (`meetingPolls`) or `/meetings/{meetingId}/registrants` (`meetingRegistrants`). A single poll lives at `/meetings/{meetingId}/polls/{pollId}`, where `GET` fetches it (`meetingPollGet`), `PUT` updates it (`meetingPollUpdate`) and `DELETE` deletes it (`meetingPollDelete`). A single registrant lives at `/meetings/{meetingId}/registrants/{registrantId}`, which supports `GET` (`meetingRegistrantGet`) and `DELETE` (`meetingregistrantdelete`).

**Has the meeting finished?** Then switch to the `/past_meetings/{meetingId}` prefix, where these operations all use `GET`. Poll results come from `/past_meetings/{meetingId}/polls` (`listPastMeetingPolls`), which is a different operation from listing a meeting's polls. Participants come from the `/participants` sub-path (`pastMeetingParticipants`), Q&A from `/qa` (`listPastMeetingQA`) and past instances from `/instances` (`pastMeetings`). Calling `GET /past_meetings/{meetingId}` with no sub-path returns the past meeting's details (`pastMeetingDetails`).